**Q: "Claude's application key" isn't required in the Claude Tag Datadog form. The API key alone should be enough, right?**

It's enough to submit the form, but not enough for the work you probably want done. That field takes the Datadog Application key, and although the connect form treats it as optional, Claude needs it to read Datadog metrics, monitors, and dashboards. Fill it in. Create the Application key under the same Datadog service account as the API key, and restrict it to read-only roles, since it's the key that holds the read scopes.